Amazon Bedrock's `bedrock-runtime` endpoint supports streaming Claude messages with stable status, but it does not stream plain server-sent events. Streaming messages is also stable on Amazon Bedrock, the Claude API, Claude Platform on AWS, and Microsoft Foundry. On Google Cloud it is stable for both forms of Claude Models on Google Cloud, the Anthropic managed one and the Google managed one.